**Q: I closed the browser tab with the page Claude Code made for me, and now I'm scrolling the terminal hunting for the link. Also, what's the little `⧉` thing under my prompt?**

You can stop scrolling: press `Ctrl+]` and Claude Code reopens the session's most recent artifact, which is the live page it published to claude.ai. The `⧉` pill below the prompt tracks this session's artifacts. With one artifact it displays that artifact's name, and with several it displays a count instead. If you're running Claude Code in fullscreen mode, clicking the pill opens the `/artifacts` list.